**How should a team keep Managed Agents config in git?**

*We create our Claude Managed Agents resources with one-off commands and track the IDs in a spreadsheet. Is there a recommended way to version all this?*

Use `ant apply`, part of Anthropic's `ant` CLI (version 2.18.0 or later). It is the recommended flow for defining agents, environments, skills, memory stores, vaults and deployments. Each resource gets one file in your repo, and each skill gets one directory.

When you run it, `ant apply` prints a plan, creates or updates whatever differs, and records each resource's ID in `claude-lock.json`:

```sh
ant apply agents/summarizer.md environments/cloud.yaml
```

Commit `claude-lock.json`. It replaces your spreadsheet, and later runs use it to update the same resources instead of creating duplicates.